**Q: A colleague insists that AWS never wrote anything about Claude Sonnet 4.5 arriving on Amazon Bedrock and that we'd have to dig through Anthropic's site. Is he right?**

No, AWS announced the model itself. The announcement was a post on the AWS blog titled "Introducing Claude Sonnet 4.5 in Amazon Bedrock", and you can forward him the address: https://aws.amazon.com/blogs/aws/introducing-claude-sonnet-4-5-in-amazon-bedrock-anthropics-most-intelligent-model-best-for-coding-and-complex-agents/. Anthropic's guide to Claude on Bedrock's `bedrock-runtime` endpoint, which covers the `InvokeModel` and `Converse` APIs, links to that same AWS post among its additional resources.